**Clicking, typing and pressing a key in one tool call**

A click, some typing and a key press would ordinarily take a computer use agent three separate turns. Anthropic's updated reference implementation for Claude lets the model emit all three as a list of sub-actions in a single call. The standard computer and browser tools need not be removed, because the added tools are custom definitions, and Anthropic suggests offering both so the model can pick. The tools, experimental as of May 13, 2026, are named `computer_batch` and `browser_batch`.